**`sandbox_egress_restricted` and other November 2026 error codes (Anthropic Java SDK)**

`sandbox_egress_restricted` was added to the Anthropic Java SDK in two stages: to Admin API write methods in version 3.7.0 (2026-11-09) and to Admin API plugin methods in version 3.11.0 (2026-11-19). Version 3.12.0 (2026-11-20) added `image_dimensions_too_large`. Version 3.15.0 (2026-11-30) added `api_key_requester_unconfirmed` to the Admin API and `user_profile_cleared` to workspace updates.